# Deciding What to Do with a Prospect Lead Table

In the partner-built Apollo plugin for Claude Code and Cowork, found in the anthropics/knowledge-work-plugins repository on GitHub, `/apollo:prospect` takes a plain-English ideal customer profile (ICP) and returns ranked, enriched decision-maker leads with emails and phone numbers.

**Reading the table.** Each row gives a rank number, Name, Title, Company, Employees, Revenue, Email, Phone and ICP Fit. A summary line reports the number of leads, the number of companies they come from, and the credits consumed. That spend was announced earlier, because the skill directs Claude to state the exact credit cost to the user before it enriches leads with `mcp__claude_ai_Apollo_MCP__apollo_people_bulk_match`.

**Judging fit.** ICP Fit compares each lead with the ICP on title, seniority, company size and industry. A lead rated Strong matches on all four, Good matches on 3 of 4, and Partial matches on 2 of 4.

**Choosing a next action.** The skill then offers five options:

- To keep the leads, choose to save all of them to Apollo. The skill bulk-creates contacts with `mcp__claude_ai_Apollo_MCP__apollo_contacts_create`, using `run_dedupe: true` for each lead.
- To start outreach, load the leads into a sequence. The skill asks which sequence and runs the sequence-load flow for these contacts.
- To learn more about one company on the list, run `/apollo:company-intel` on it.
- If the list misses the intended audience, refine the search by adjusting filters and running it again.
- To copy the leads elsewhere, export them as a CSV-style table.